Two maintainers of a home-brewing assistant on Claude Fable 5.1 disagree about how to catch Claude losing earlier reasoning: one wants to watch error messages, the other a response header.

Neither is the place to start. Preserved thinking invalidates `thinking` blocks when something sent earlier in the conversation is edited, so detection comes from comparing consecutive requests with `prefix_diff.py`, a script of the `/claude-api preserved-thinking-migration` workflow. It reads only what the app sent and works whatever shape the response takes.

The Claude API's response then confirms and explains the finding. In order of reliability, the surfaces are:

1. `input_transformations` in the body, which is the contract and needs the `thinking-binding-controls-2026-08-01` beta header.
2. The `anthropic-thinking-prefix-mismatch` header, unpublished and present only sometimes.
3. The 400 text when `prefix_mismatch_behavior` is `"error"`.